**Cutting the second-turn wait on a very long prompt**

A follow-up question normally makes the model reprocess the whole system prompt and the earlier turn before it answers. With a system prompt of about 146,000 tokens on Haiku 5.5 at low effort, the Claude Cookbook (November 2, 2026) measured that second-turn wait at 1.7s, and then at 0.5s after one change, each figure the median of five runs. That change was the Claude API's prompt caching. Its gain in time to first token is larger when the cached prefix (the repeated start of the prompt) is bigger and when more calls share it, which favors long, many-turn tasks.